Dmitri manages operations for a mail-order tea company. He has been caught before by integrations that cover only a slice of a service and fall behind when new features ship, so he wants to know how complete this one is before relying on it.

For the Bird plugin in the Claude marketplace, Bird's answer lies in how the tools are made. They are generated from Bird's live API, the programming interface that Bird's own dashboard also runs on. Because both draw on that one surface, Bird says that whatever a user's account can do, Claude can do through the plugin.

Bird adds that the tool list a client shows is always the current one and grows as Bird does. To see what is available today, Dmitri connects Bird and reads the list of tools in his own client.